**Connection Timeout in Zoom RTMS**

Connection Timeout is the entry in the Zoom Plugin for Claude's RTMS troubleshooting guide for a Zoom RTMS WebSocket connection that times out. It gives three possible causes: network issues, a firewall blocking WebSocket, and an expired server URL. The matching fixes are to check network connectivity, to ensure the firewall allows WSS (secure WebSocket), and to use a fresh webhook payload instead of caching URLs.